**When Claude moves a folder or reads an image without a label check**

Moving, copying, or deleting a folder doesn't make Claude look at the Microsoft Purview labels of the files within it. A text file, an image, an archive, or an email message saved as a file isn't examined for a label either. On email, an attached image, text file, attached message, or cloud link depends entirely on the label of the email carrying it. These items fall outside what is checked by sensitivity label blocking, a beta feature for Claude Enterprise plans.